Marco is setting up configuration for a small backend service that reads Zoom co-browsing data. He has two blanks to fill: the address that every request starts with, and the machine-readable specification his team should treat as the final word on paths.

Both values appear in the Cobrowse SDK API reference of the partner-built Zoom plugin, in Anthropic's knowledge-work-plugins repository. The reference names its canonical source as the OpenAPI JSON document at https://developers.zoom.us/api-hub/cobrowse-sdk/methods/endpoints.json, which is the official Zoom API Hub document that the reference mirrors. It gives the base URL as `https://api.zoom.us/v2`. Marco joins the base URL with an endpoint path to form a full address, as in this request for live sessions:

```
GET https://api.zoom.us/v2/cobrowsesdk/live_sessions
```